**Versions across Claude Code release channels**

Release channels are two Claude Code marketplaces that point at different refs of one plugin, for example `stable` and `latest`. The `version` in `plugin.json` should differ between those two refs. A maintainer can instead omit `version`, in which case the commit SHA distinguishes them. Claude Code detects updates by comparing versions, so when a ref moves and the version stays the same, users remain on the cached copy.